**How big is Doctolib, and what does it actually do? I saw it mentioned as a Claude Code customer.**

Anthropic's Claude Code case study describes Doctolib as a large European healthcare company that has been active since 2013. It serves 580,000 health professionals and 90 million patients. For practitioners, the Doctolib platform acts as an operating system that organizes their workflows, with electronic health records, diagnostic support, prescription management and AI-powered clinical solutions. Its patient management tools handle scheduling, teleconsultation and practice operations. On the patient side, the case study says Doctolib simplifies access to care with secure, proactive health management.